**First results, late results and everything in between**

Tool output in a Claude Messages API application with async tools is untrusted in all its forms: the first result for a call, the late result sent when the slow work finishes, and any other tool's output while a call is running. It belongs inside `tool_result` blocks. It shouldn't be moved into `system` prompts or plain user `text` blocks. Following this practice lowers the prompt injection risk but doesn't remove it.